**Two resume errors that don't call for a different token**

Not every rejected resume attempt in Claude's Resumable Messages beta means giving up the token. If the request drifted from what the token permits (an altered field, block, beta header or user profile, possibly reordered keys, or a `max_tokens` value set too low), repair that part and keep the token. The 400 code for this case is `resumption_request_changed`. If the trouble is the token value, because it's malformed or wasn't issued by Anthropic, pass the token without any modification. That case is reported as `resumption_token_invalid`.